**Worked Example: Drafting the Laboratory Entries of Section 8.2**

Suppose a writer is preparing a multi-site Phase 2 protocol with the FDA clinical protocol template from the clinical-trial-protocol skill in Anthropic's anthropics/healthcare repository. The trial uses two laboratories: a central one for safety evaluations and a second for pharmacokinetic studies and flow cytometry. Two entries of Section 8.2, Safety and Other Assessments, apply.

*Biological specimen collection and laboratory evaluations.* The writer lists the specific test components, then the estimated volume and type of specimen each test needs. The template wants laboratory methods that allow longitudinal and cross-sectional comparison, and its examples are a consistent method throughout the study or a single central laboratory for multi-site studies. The writer therefore records that all sites send safety specimens to the central laboratory. Since more than one laboratory is involved, the draft specifies which evaluations each one does.

*CLIA.* Within the same entry, the template says compliance with the Clinical Laboratory Improvement Amendments (CLIA) of 1988 should be addressed. Where compliance is not required, a brief discussion explains why. The writer also states whether any laboratory tests, such as diagnostics, are being developed concurrently or are commercially available.

*Special assays or procedures.* Pharmacokinetic studies and flow cytometry assays are among the template's examples for this entry, alongside immunology assays, microarray and DNA sequencing. For research laboratory assays, the writer names each assay with its estimated specimen volume and type, and assigns the assays to the second laboratory. Special instructions for preparing, handling, storing and shipping specimens get a brief explanation here, and the detailed discussion goes in the study's MOP, the companion document for procedural detail.

The skill's README describes generated protocols as preliminary and not an official FDA or IRB determination or approval.